A small vendor sells a software-spend tracker and is adding Claude as a data feed. Some customers build on Claude Platform through the Claude Console, and others use Claude Enterprise on claude.ai. The developers fear they must maintain two separate connectors.

One API serves both product types: the Usage and Cost Analytics API, which is in beta and reports usage and cost. The credential depends on the customer's product:

| Customer's product | Credential |
| --- | --- |
| Claude Console (Claude Platform) | Admin API key (`sk-ant-admin01-...`) or another Admin API credential |
| Claude Enterprise (claude.ai) | Analytics API key |

The connector's setup screen can ask which product the customer uses and request the matching key. The legacy alternatives each cover one product. The Usage and Cost API is available to Claude Console organizations, and the cost and usage endpoints of the Claude Enterprise Analytics API are available to Claude Enterprise organizations.